**The `www.` prefix in web tool domain lists**

`www.` gets no special handling in the `allowed_domains` and `blocked_domains` lists of Claude Managed Agents (beta header `managed-agents-2026-04-01`). It is an ordinary subdomain, and a subdomain does not cover its parent. An entry of `www.example.com` on `web_search` or `web_fetch` therefore leaves `example.com` unmatched. The bare domain covers the two hosts, as in this Python entry:

```python
{"name": "web_fetch", "allowed_domains": ["example.com"]}
```